A platform engineer at a food delivery company is building a monthly chart of how much the company uses Claude and what it costs. His first plan is to fetch individual event records and add them up in his own code.

Anthropic provides two analytics APIs for this kind of question: the Claude Enterprise Analytics API and the Claude Code Analytics API. Both return aggregated usage and cost figures, intended for IT, FinOps, and platform teams. A spending chart needs such totals, so an analytics API fits.

The Claude Compliance API works at another level of detail. It returns per-event records for security, legal, and compliance teams. One record might have the type `claude_chat_created`, with a `created_at` timestamp and an `actor` identifying the user. That suits finding who did what and when, while the analytics APIs supply the summed figures.